Most cloud accounts used with Claude are linked to Anthropic by entering an ID in the Verification Portal, but two goals on Amazon Bedrock begin on the AWS side. Those goals are zero data retention (ZDR) and Enterprise Frontier Safeguards (EFS). A company that wants ZDR for itself asks its account team how to begin. One that wants ZDR for end customers uses the guide "Set up ZDR for your end customers". For EFS, the guide is "Enterprise Frontier Safeguards on Amazon Bedrock".